Anthropic's payments and financial records block is not limited to agents that pay. Its first three sentences apply to any Claude agent that handles customer records, so Anthropic recommends adding the block to the system prompt there too. Those sentences read:

```text
Do not copy full account numbers, full card numbers or full government ID numbers into files, messages or notes unless the task needs them in full. Check who will read the result before you include any of these. Use the last four digits where a reference is enough.
```

The exception matters: full numbers remain allowed when the task needs them in full.